Claude generates a complete LaTeX document when given handwritten math notes and a request for course materials. The document is ready to print as a PDF and comes with professional formatting, colored boxes, formulas and typography prepared for students. In the Claude Academy calculus example, handwritten integration notes became a textbook chapter on Integration Techniques, delivered as both LaTeX source and a compiled PDF.